The prompt cache on Claude Platform has a default duration of 5 minutes, and a 1-hour duration is also available. The choice matters for Claude Opus 5.6, which can be more likely to run long commands or tests. The cache may expire before such a command returns. Developers whose commands take longer than the 5-minute default should use the 1-hour cache duration, keeping in mind that writes to it cost more.